No ZDR ahead and a user profile that stays: for a customer in this position, a platform on Claude Platform ends Enterprise Frontier Safeguards (EFS) in a fixed sequence. Requests are first moved away from EFS. The eligibility mark, which EFS shares with zero data retention (ZDR), comes off the profile next. To see the result, the platform finally retrieves the user profile and reads the status in `programs.efs`, spelled `Programs.Efs` in C# and Go.